**Explaining the token reduction to my team**

*I have to present programmatic tool calling on Friday. What are the actual mechanisms behind the lower token use?*

There are three. In this Claude API feature, Claude writes a script that calls your tools inside the code execution container (tool version `code_execution_20260120` or later).

1. Individual tool results go to the script and never join Claude's context. Only the final code output does.
2. Filtering, aggregation and other transformations happen in code, which consumes no model tokens.
3. Several calls share one code execution, and that costs less overhead than separate model turns.

A log tool illustrates the first two: the script can fetch a full log and print just the last 10 error lines.